**I learn faster from running code than from reading guides. Has Anthropic published an implementation of legal summarization with Claude?**

It has. The Claude Cookbook includes a summarization recipe that shows an example legal summarization implementation using Claude. You can find it at https://platform.claude.com/cookbook/capabilities-summarization-guide. Note that the recipe is named for summarization, so look for it under that term and not under a legal heading. As you adapt the example to your own documents, two decisions remain yours to make before building: which specific details each summary should extract, and which success criteria you will use to judge the quality of the results.